**We're moving our client list over from another CRM, and some of those people are already in itinovo. Will importing through Claude leave me with duplicates?**

The `import-clients` skill of the itinovo CRM plugin is described as avoiding that. According to its Claude marketplace listing, it updates the clients already in itinovo "instead of doubling them". The skill accepts a client list from a spreadsheet, a CSV or another CRM's export, so your case is among those covered. During the import it also cleans names, countries and phone numbers. itinovo itself is a CRM for travel agencies, tour operators and DMCs.